An invoice-scanning service streams line items from Claude into an accounting system. Its requests use structured outputs. The team already has a shared helper that saves a broken-off answer and asks Claude to carry on, and someone proposes reusing it here.

This is the case where the helper must not run. On the Claude Messages API, the usual recovery for an interrupted stream is capture-and-resume: keep the partial response, send a continuation request and stream the rest. A stream with structured outputs or strict tools is the exception. When such a stream is interrupted, don't continue from the partial output. Discard it and send the request again.

In practice, the invoice service checks how a request was built before recovering. If it used structured outputs or strict tools, the service throws away the received fragment and repeats the original request.